Quick entry in Claude Desktop on Mac (macOS 12 or later) is designed for getting Claude's help without breaking flow. For code review, it shares error messages or application windows for debugging assistance. For quick answers, it reaches Claude without switching away from the current task. For research and writing, it captures screenshots while browsing so the user can ask contextual questions. For brainstorming, its voice dictation (macOS 14 or later) allows hands-free ideation.